**Q: Claude Code just stopped with "API Error: 500 Internal server error". Did I break something with my prompt?**

That message means the request failed with a 5xx server error. It's a server-side issue and usually temporary. On the Anthropic API the full text reads:

```text
API Error: 500 Internal server error. This is a server-side issue, usually temporary — try again in a moment. If it persists, check https://status.claude.com.
```

Wait a minute and send your message again. The last sentence tells you where to look up service health, and it changes if you connect through another provider or a custom gateway. The error means the same thing in the CLI, the Desktop app, and cloud sessions.